The Bitrise MCP plugin in the Claude marketplace, which manages mobile CI/CD on Bitrise from an AI assistant, includes tools for apps, groups, and testers. For apps it lists `create_connected_app` and `delete_app`. Its group tools include `create_workspace_group` and `add_member_to_group`. Testers are handled by `create_tester_group` and `add_testers_to_tester_group`.